**How to sign in to Claude Desktop with Claude for Government for the first time**

Your agency sets up Claude Desktop for you. You don't create a separate Claude account, because your existing work account is what you sign in with.

1. Open Claude and select **Sign in with your organization**. The app displays a pairing code and opens your browser.
2. In the browser, enter your work email and select **Continue**.
3. Complete your agency's usual sign-in.
4. Read the system-use notification and acknowledge it.
5. Compare the code in the browser with the pairing code in Claude. When they match, select **Approve**.
6. Return to Claude. If it asks you to confirm the account, check that the email address is yours and select **Continue**.
7. If Claude asks what kind of work you do, pick a role and select **Continue**. If a guided setup starts, follow it or select **New** in the sidebar.

**What to check on the home screen**

Type what you need in the message box. The model picker shows the models that your organization has given you. An empty picker after a successful sign-in is a reason to contact your organization's owner and ask them to check your access.

You may also have Code, the part of Claude Desktop meant for software development. It appears only if your organization provides it. In version 4 or later, you open it from its icon at the top of the sidebar, and it works directly in the folder that you open.